**Q: Why would the subagent that proposes fixes for my Claude app need to know how noisy the eval is? It only reads transcripts.**

It needs that figure to judge whether a fix is worth proposing. In eval hill-climbing, the analyzer subagent works out the most a fix could gain, which is what the affected cases now lose on the target metric. It then compares that maximum with the noise floor, the score variation between runs of unchanged code. Give it the approximate floor as ±X:

> The noise floor on `<metric>` is about `<±X>`: if a full fix would still land inside it, say so instead of proposing a change.

When even a complete fix falls inside the floor, the analyzer reports that finding and writes no diff.